**Q: I figured I'd keep the example task in our Claude Code announcement generic, so it applies to every team. Good idea?**

No, generic examples don't convert, meaning they don't get readers to try the tool. Choose one concrete first task before you send, and make it a real bug or file from your company's own codebase. Anthropic's Claude Code communications kit gives this as the kind of wording that works: "fix the flaky test in `auth_test.go`".

That filename is an illustration, so substitute one from your own repository. The kit's draft prompts contain placeholders for this purpose, as in "The test in [file] is flaky — figure out why and fix it". Replace `[file]` with a test from your codebase before the announcement goes out.